A team that needs more slides in a PowerPoint deck it has already designed usually wants the additions to look like the originals. The Claude marketplace lists a plugin that claims to do this: slides it inserts follow the fonts, colors and layouts already in use, the design is not broken, and the other slides remain as the team made them. That plugin is Brightdeck, which can edit existing decks as well as extend them.